**"Held out" means I run the test cases once at the very end, correct? I'm tuning a Claude app against an eval with a plain train/test split.**

Not in the default two-way split. There, test is scored every round alongside train. What's withheld is its transcripts: the analyzer, which reads transcripts to propose the next change, opens only those from train and never those from test.

Because the analyzer fixes the specific cases it sees, the number you report has to come from cases it never read. So the test score does two jobs: it picks the winning round, and it's the headline result. Saving test for the end belongs to the optional three-way split, meant for large sets of about 150+ cases.